A hold is the time during which an application leaves Claude's `wait` call unanswered, in async tools on the Claude Messages API. Hold only when the response calls nothing but `wait`. The hold ends when a running call finishes, and at the latest after the smallest of your `max_wait_seconds` value and each wait call's integer `timeout_seconds` input. A response that also calls other tools gets a limit of 0, which just collects calls that are already done.

```python
MAX_WAIT_SECONDS = 600  # same value as max_wait_seconds in tools
limit = 0
if all(call.name == "wait" for call in calls):  # calls: the response's tool_use blocks
    timeouts = [call.input.get("timeout_seconds") for call in calls]
    limit = min([MAX_WAIT_SECONDS, *(t for t in timeouts if isinstance(t, int))])
```